When the network fails rather than the Claude API answering with an error status, a Go program's status switch never runs. The reason is the type: the Go SDK uses `*anthropic.Error` for non-2xx responses, while transport problems come through as other types, for instance a `*url.Error` around a `*net.OpError`. The place to deal with them is the `else` branch of the unwrapping check.

```go
if errors.As(err, &apierr) {
    // switch on apierr.StatusCode
} else {
    // transport-level failure
}
```